**Q: To filter connector usage down to GitHub, I have to pass the exact stored string with the exact casing, right?**

No, matching is looser than that. On the Claude API's `GET /v1/organizations/analytics/connectors` endpoint, a `filter[]=connector_name:{value}` filter matches case-insensitively. A display name such as 'GitHub MCP' also matches its normalized stored form, 'github'.

```
GET /v1/organizations/analytics/connectors?date=2026-06-01&filter[]=connector_name:GitHub
```

Some rows have an opaque connector id as their `connector_name` instead of a readable name. For those rows, the filter also matches the connector's display name, which responses return as `connector_display_name`. Display names are not unique, so keep that in mind when filtering by one. The endpoint is available on a Claude Enterprise plan with an API key that has the `read:analytics` scope.